`managed-settings.json` holds Claude Code managed settings, the administrator policy for Claude Code. On a machine that has no such settings yet and is used with Claude Desktop on third-party (3P), this is the example to start from:

```json
{
  "parentSettingsBehavior": "merge",
  "env": {
    "HTTPS_PROXY": "http://proxy.example.com:8080"
  }
}
```

To deploy an environment variable, the administrator replaces the `HTTPS_PROXY` line with it. To deploy a key, the administrator replaces the `env` block with it. The `"merge"` value keeps Claude Code from ignoring the managed policy values that Claude Desktop supplies.